**Anatomy of a paused response, please**

*First time using Resumable Messages on the Claude API. Which fields should I read when a turn pauses?*

Three fields matter in this beta feature:

- `content` contains the blocks that finished.
- `incomplete_content` contains the output that was cut off, for example an `incomplete_text` item.
- `stop_details.resumption` has the type `available` and carries the resumption token.

Imagine a response that finishes its `thinking` block and then hits the limit while writing text. Its `stop_reason` is `max_tokens`, the thinking block sits in `content`, and the partial text sits in `incomplete_content`. The token stands for that incomplete block, which is why you never send the partial item back.